**Parallel calls don't help me, because each of my tool calls depends on the previous result. Does programmatic tool calling still offer anything?**

It does. Multistep workflows are a core use of programmatic tool calling on the Claude API. The code that a supported model such as claude-sonnet-5-6 writes can call tools one after another or in a loop, and the model isn't sampled between those calls, which saves both tokens and latency.

Dependencies between calls are handled as conditional logic: the code inspects an intermediate tool result and decides what to do next. A script might look up an account and fetch its invoices only when the balance is overdue. You still return each tool result when execution pauses. The feature needs code execution version `code_execution_20260120` or later.